**Q: Could someone show me a working config that makes Claude Code check out from Subversion instead of creating a git worktree?**

Add a command hook under `hooks.WorktreeCreate`, which replaces the default `git worktree` behavior, and swap in your own repository URL:

```json
{
  "hooks": {
    "WorktreeCreate": [
      {
        "hooks": [
          {
            "type": "command",
            "command": "bash -c 'NAME=$(jq -r .name); DIR=\"$HOME/.claude/worktrees/$NAME\"; svn checkout https://svn.example.com/repo/trunk \"$DIR\" >&2 && echo \"$DIR\"'"
          }
        ]
      }
    ]
  }
}
```

The command pulls the worktree `name` from the JSON on stdin and checks out a fresh SVN copy into a new directory. `>&2` sends the checkout output to stderr, and the final `echo` prints the path that Claude Code reads. `.worktreeinclude` isn't processed with this hook, so copy files like `.env` in the script if you need them.